**Can an author approve their own policy change?**

Editing the approval rules of a GitHub repository doesn't guarantee a second reviewer. A pull request that touches those rules can need someone with write access, but its author may be that someone, and so may an account run by a script or an agent (a machine user), since it's counted as a person. This is how Claude Approvals handles its policy files, which belong to the category it calls protected files.